While listing open ports on a shared Mac mini, Aisha sees that the process running her team's Claude Code cloud sessions answers health and metrics requests from other machines in the office. Her monitoring agent lives on the same Mac, so she needs only local access.

That process is the self-hosted runner, part of self-hosted environments, which are in public beta on Team and Enterprise plans. By default its `/healthz` and `/metrics` listener binds to every network interface. Passing `--health-host 127.0.0.1` serves both endpoints on `127.0.0.1` only.

```bash
claude self-hosted-runner \
  --environment-secret-file /etc/runner/secret \
  --health-host 127.0.0.1
```

The flag requires Claude Code v2.1.341 or later, so Aisha checks her installed version first. It has no environment variable and must be given on the command line.